**Do agent memory files need a review before switching models?**

*Our agents keep memory files and notes that they mostly wrote themselves. Those are just data, so they can move to Claude Fable 5.2 untouched, right?*

No, they belong in the audit. When you migrate to Claude Fable 5.2, read everything you carry over: system prompts, skills, agent files, memory files, notes, and harness text (what the code running your agent shows the model). Wherever a practice was designed for an earlier model, remove it or test it.

Memory files and notes collect cautions over time, including ones the model might have written. Delete cautions whose reason no longer holds, and rewrite absolute rules with their scope and reason. Make these edits in new conversations only. Resuming a stored conversation after changing `system`, `tools`, or an earlier message can produce a 400 error on Claude Fable 5.2.